A malicious package, or any other code that can open a file holding your API key, could pass that key to whatever site it is able to reach. For that reason Claude Science (beta) treats one option as not recommended and meant for cases where the service lacks a connector and you accept the risk: reading the key from a file on your own compute, such as a connected server. Before doing so, Claude asks you, then gives instructions for saving the key. Use a revocable, limited-access key and keep it out of the chat entirely.